Someone who wants to see what a realistic Claude Code configuration looks like can start from one of three documented examples, chosen by who the settings are for. Settings for a single developer go in `~/.claude/settings.json`. A team commits its shared settings to the repository as `.claude/settings.json`, and an organization uses `managed-settings.json`. Treat the examples as believable files to borrow parts from, since not one of them is put forward as a recommended starting configuration.